A parent paying for a daughter's study apps has watched her drop each one after a week, and asks whether students stick with any AI study platform for long.

Anthropic's case study on StudyFetch, a learning platform built on Claude, reports that some students maintained study streaks of over 240 days. The figure describes some students and is not an average. The case study attributes this engagement to StudyFetch's implementation of spaced repetition, which is review spread out over time, and of interactive learning. CEO and co-founder Esan Durrani said time on the platform is not the end in itself: "Our goal isn't just engagement, it's actual learning." In his account, "Students spend hours on our platform because they're truly mastering the material."